After changing how his pet-supply store's assistant is configured, Devon wonders whether the repeated opening part of each request is still being reused from one turn to the next.

Claude Commerce Agents (the anthropics/commerce-agents repository) gives him a number to check: `cache_read_input_tokens`. He can read it in two places. One is the `turn_complete` event, which `stream_turn` emits on the Messages API path. The other is the line that each model call logs on its runtime's logger.

The test is to send two turns and look at the value on the second. Zero on a second turn means the prefix changed, so caching is not confirmed, and Devon should look for whatever made the start of the request differ between the two turns.